# Depreciation and Prepaid Amortization Compared

The journal-entry-prep skill, part of the Finance & Accounting plugin in Anthropic's anthropics/knowledge-work-plugins repository on GitHub, covers two entry types that spread a cost across periods. Fixed asset depreciation books periodic expense for tangible and intangible assets. Prepaid expense amortization spreads a prepaid amount over its benefit period.

| | Fixed asset depreciation | Prepaid expense amortization |
|---|---|---|
| Typical debit | Depreciation/amortization expense, by department or cost center | An expense account, such as insurance, software or rent |
| Typical credit | Accumulated depreciation/amortization | Prepaid expense |

**How the amount is set.** For fixed assets, the skill describes three methods. Straight-line is (Cost - Salvage) / Useful life, and the skill calls it the most common for financial reporting. Declining balance is an accelerated method that applies a fixed rate to net book value. Units of production rests on actual usage or output measured against the total expected. For prepaids, the skill does not list alternative methods. It advises maintaining an amortization schedule that shows start and end dates and monthly amounts, and verifying that new prepaids join the schedule promptly.

**What falls under prepaids.** The common categories in the skill are insurance premiums (typically 12-month policies), software licenses and subscriptions, prepaid rent if applicable under the lease terms, prepaid maintenance contracts, and conference and event deposits.

**When a prepaid departs from its schedule.** Two cases call for review. An item whose amount is immaterial may be one that should be fully expensed. A contract that has been cancelled or terminated may require accelerated amortization.